**Choosing a sandbox for MCP programmatic tool calling**

MCP programmatic tool calling (code mode), where a model writes code that calls Model Context Protocol tools, requires the client to implement a sandbox. Three things determine which sandbox is right: the language the model should write, the language of the host application, and the amount of isolation needed. MCP's client best practices name Deno, `isolated-vm`, Monty, pctx and Wasmtime as example runtimes. Those names are not endorsements, so each runtime's maturity should be evaluated for the use case at hand.